# A pairing session about cutting old turns on Claude Sonnet 5.5

**Mira:** Our Claude API chat tool drops the oldest messages when history grows and resends the rest, thinking blocks included. Is a plain cut safe?

**Owen:** It isn't, wherever the prefix check runs. Models with preserved thinking check each returned thinking block against the conversation that produced it, and thinking in turns after a cut fails.

**Mira:** Would writing our own summary help?

**Owen:** Turns kept after it fail too. Turns Claude generated while our code was summarizing in the background have the same problem, and so do turns kept by pausing after compaction at a token threshold. That makes four cases, counting the cut.

**Mira:** I read that `prefix_mismatch_behavior` can drop failing blocks for us.

**Owen:** It lives in `thinking.block_binding` and needs the `thinking-binding-controls-2026-08-01` beta header. On Claude Sonnet 5.5 and Claude Haiku 5.5, though, `block_binding` functions only when thinking is `{"type": "adaptive"}`. Are we on adaptive?

**Mira:** No.

**Owen:** In that case we either meet every condition for kept thinking, which starts with using API compaction (beta), or we strip the blocks ourselves.

**Mira:** Strip the `thinking` blocks, you mean.

**Owen:** Those and the `redacted_thinking` blocks. All other blocks in the turn stay. Claude Sonnet 5.5 will read those turns minus that reasoning, so watch usage, because output tokens can rise.

**Mira:** What if we retain no turns at all?

**Owen:** Then put our summary and the next instruction together in one user message and send only that. No earlier thinking goes in the request, so none can fail, and whatever thinking comes afterward is valid.